Manual test scripting and specialist review have historically been what reliability and safety depended on in fields like claims processing, network operations, and silicon validation. That characterization comes from claude.com's customer story about UST, the digital transformation company that does this work for its clients. The story calls these settings high-stakes engineering environments and states that UST is now deploying Claude inside them.